**Q: We embedded the Zoom-hosted agent portal iframe and it works. I assume I can restyle and rearrange its interface from here to match our support tool?**

No, the agent portal UI of the Zoom Cobrowse SDK cannot be customized with the iframe approach. The get-started guide in the Zoom plugin (anthropics/knowledge-work-plugins) says that a custom agent UI calls for npm integration with BYOP mode. BYOP stands for Bring Your Own PIN: your app generates the code that the agent enters to connect, instead of relying on the 6-digit PIN that Zoom creates. It is enabled with `"enable_byop": 1` in the JSON Web Token (JWT) payload, and the custom PIN is passed when the session starts.